**Audit checklist for a shared request builder that targets Claude Sonnet 5.6**

Shared helpers often attach defaults that the calling code never sees. Before you route Messages API traffic to `claude-sonnet-5-6`, inspect the final request that the helper produces. Each of the five items below can cause a 400 error.

- [ ] **Is `thinking` absent or adaptive?** The acceptable choices are omitting the field and setting its type to `"adaptive"`.
- [ ] **Does anything rewrite history?** Thinking blocks are the response content blocks of type `thinking`. When a later request returns them to Claude Sonnet 5.6, all content that precedes them must be left as it was. Look for code that edits earlier turns between calls.
- [ ] **Does any path force a tool?** Tool choice may be `auto` or `none`. The values `any` and `tool` are forced tool use, and each caller that relies on them needs an alternative to forced tool use.
- [ ] **Are sampling defaults injected?** Remove `temperature`, `top_p` and `top_k`. The rule is to omit these parameters, so changing their values is not the fix.
- [ ] **What is the final message?** Prefill means writing the start of the assistant's reply as the last entry in `messages`. Claude Sonnet 5.6 requests must not end that way. In the C# and Go SDKs, search for `Messages`, with a capital letter.

Four of these checks need only the outgoing request. The history check is different, because it compares what is sent now with the conversation that existed when the thinking block was produced, so a single-turn test will not exercise it. Run a multi-turn exchange, such as a tool-use loop, to cover it.

If a third-party framework or gateway adapts requests by model ID, use a release that recognizes `claude-sonnet-5-6`. Otherwise it might send settings that the model rejects.